**How do I try out my Claude Code plugin's MCP tools on my own machine?**

The tool-usage guide in the mcp-integration skill of Anthropic's plugin-dev toolkit gives five steps for local testing of MCP (Model Context Protocol) tool usage:

1. Configure the MCP server in `.mcp.json`.
2. Install the plugin locally in `.claude-plugin/`.
3. Verify that the tools are available with `/mcp`.
4. Test the command that uses the tools.
5. Check the debug output with `claude --debug`.

The `/mcp` command in step 3 shows the available MCP servers, the tools each one provides, their schemas and descriptions, and the full tool names.